Sofia, a technical writer, drafts long replies to Claude Code in her own text editor. Once the editor opens, she can no longer see what Claude just said, so she copies the answer into a scratch window first. The setting `externalEditorContext` removes that step: it shows Claude's last response as comments when she presses Ctrl+G to edit.

Where the key goes differs from most Claude Code settings. Its scope is `Global config`, the short group of keys that Claude Code keeps in `~/.claude.json` instead of a settings file. It therefore doesn't belong in `~/.claude/settings.json`, `.claude/settings.json`, or `.claude/settings.local.json`. Sofia adds `externalEditorContext` to `~/.claude.json`, the file directly in her home directory.